If you approve the wrong action while reviewing what Claude Code's auto mode blocked, you can reverse it until `Esc` closes the dialog and applies your approvals. To withdraw a single approval, go to its row and press `Enter`, which works for rows approved by either `r` or `Enter`. To leave with every approval thrown away, press `Ctrl+C` two times. Both options apply to the terminal's **Recently blocked** tab in `/permissions`.